**I've been searching the tunnel log for our connector's display name and can't match anything. How do I tie a log entry to a connector in a Claude Enterprise MCP tunnel?**

Match on the hostname. On Docker Compose, each `request completed` line in the log of `mcp-proxy` (the tunnel stack's proxy) has two fields you need when verifying. The first, `request_host`, is where you look for the connector's hostname. For a connector URL of `https://docs.abc123.tunnel.anthropic.com/mcp`, that hostname is `docs.abc123.tunnel.anthropic.com`. The second, `status`, holds the response from your MCP server. So pick the line by `request_host`, then judge the result by `status`: `200` or `202` at the time of the test request means the tunnel works.